`updated_at` records when a memory store was last changed, in RFC 3339 format, as documented for the `anthropic_beta_memory_store` data source in the Anthropic Terraform provider. It is updated when the store's `name`, `description` or `metadata` changes, and also when the store is archived. Changes to the memories inside the store don't update it.